For a remote dance class held on Zoom, an instructor wants smooth motion so students can study her footwork afterwards. Her nephew, who writes the capture code, planned to pull PNG frames at 30 per second through the `@zoom/rtms` SDK, which receives meeting media.

That combination is outside the documented limits. The RTMS SDK quickstart in the partner-built Zoom plugin (anthropics/knowledge-work-plugins) says the `fps` setting in `setVideoParams` ranges from 1 to 30, but the ceiling depends on the codec. JPG and PNG reach at most 5 fps, while H.264 goes up to 30 fps. To get 30 frames per second he switches `codec` from 6 (PNG) to 7 (H.264):

```javascript
client.setVideoParams({
  contentType: 3,    // RAW_VIDEO
  codec: 7,          // H.264
  resolution: 2,     // HD (720p)
  fps: 30,
  dataOpt: 3         // Single active speaker
});
```